Three people at a museum want feedback on a ticket kiosk interface. The designer has her screens in Figma, the developer has a saved file, and the curator has only an idea in her head. They ask how Claude would get hold of the design in each case.

The design-critique skill, part of the Design plugin in Anthropic's anthropics/knowledge-work-plugins repository, gives Claude an instruction for each: "If a Figma URL is provided, pull the design from Figma. If a file is referenced, read it. Otherwise, ask the user to describe or share their design."

So the designer passes her Figma URL to `/design-critique`, and Claude is told to fetch the design from Figma. The developer references his file, and Claude is told to read it. The curator, who supplies neither, should expect a request to describe the kiosk or share something that shows it.